**Which Go version terraform-provider-anthropic requires**

To find the oldest Go release that can be used to work on anthropics/terraform-provider-anthropic, open `go.mod` and read its `go` directive; the contributing guide points there for the minimum version instead of giving a number. A developer also needs the Terraform CLI installed. Those two tools, Go and the Terraform CLI, make up the listed prerequisites for developing the Anthropic Terraform provider.